Entries of a `fallbacks` list accept five keys and no others: `model`, `max_tokens`, `thinking`, `output_config` and `speed`. The list belongs to server-side fallback, the Claude API beta that retries a classifier-refused request on other models. Each entry gets one attempt, and then the next entry runs. The API returns a 400 error for an unknown key and for a list outside the range of 1 to 3 entries.

```json
{
  "fallbacks": [
    { "model": "<fallback model ID>", "max_tokens": 1024 }
  ]
}
```